A practitioner handling several clients in Anthropic's claude-for-legal product-legal plugin has five ways to manage matters. To open one after a short intake, the subcommand is `new <slug>`, with the slug naming the matter. Seeing every matter with its status and active flag calls for `list`. Changing the active matter uses `switch <slug>`, archiving one uses `close <slug>`, and working at practice level only, detached from any matter, uses `none`. All five belong to the `matter-workspace` skill, whose arguments are `<new | list | switch | close | none> [slug]`. For example:

```
/product-legal:matter-workspace switch acme-msa-2026
```